**Which Claude models support a self-written refusal retry?**

*Question:* Supported models for detecting a refusal and resending to another model in my own code? Exact IDs, please.

**Answer:** Handling `stop_reason: "refusal"` yourself and retrying on a second model is supported for twelve Claude models:

- Fable: `claude-fable-5-2`, `claude-fable-5-1`, `claude-fable-5`
- Mythos: `claude-mythos-5-2`, `claude-mythos-5-1`, `claude-mythos-5`
- Opus: `claude-opus-5-6`, `claude-opus-5-5`, `claude-opus-5`
- Sonnet: `claude-sonnet-5-6`, `claude-sonnet-5-5`
- Haiku: `claude-haiku-5-5`

Claude Haiku 5.5 stands out in that group because it has no server-side fallback, which makes a retry in your own code the approach to use for it. Whichever model receives the retry validates the request as usual, so make sure your settings fit it.